Inference geography that the workspace doesn't allow causes several errors in a Claude Managed Agents (beta) session with async tools. A `user.message` event gets a 400, and an answer to a call might get the same error. On the stream, `model_request_failed_error` can appear, with a message that doesn't name the geography. You can still interrupt the agent. Allow the geography again, and after the stream error, send a message.